Customers of a parcel locker service type "Has my package arrived?" and never get a status. The developer had added a shipment lookup function to the Claude Messages API request and assumed every response would be a finished answer to display.

The response is waiting on the application. The lookup is a client tool, a tool that runs in the developer's own code. When Claude calls one, the response comes back with `stop_reason: "tool_use"` and contains one or more `tool_use` blocks, each a structured call to a tool.

The app should check for that stop reason before showing anything. When it appears, the code runs the requested operation, here the shipment lookup, and sends the outcome back to Claude as a `tool_result`. The handler should allow for several `tool_use` blocks, since one response can carry more than one.